Canva autofill, the API feature that fills a template's fields with content, fails silently in two situations, according to the gotchas file of the canva-creator skill in Anthropic's small-business plugin. One is a missing field value, and the other is a reference to an `asset_id` that doesn't exist. In both, autofill renders empty placeholders. The output is a professional-looking template with blank white rectangles where the product photo and headline should be.